Developers who want answers drawn from the web do not have to write a search client or a page downloader for the Claude API. A user-defined tool obliges the application to execute each call and send the result back, but server-side tools leave nothing to execute client-side. Claude forms the queries, fetches the pages and processes what comes back once the definitions are in the request. The two tools that work this way are web search, for searching, and web fetch, for retrieving page content.